**Values of `sshHostAllowlist`**

`sshHostAllowlist` decides which hosts users can reach with SSH remote sessions in Claude Desktop on third-party (3P), 1.40609.0 or later.

| Value | Result |
| - | - |
| Unset | Off, unless a Claude Code managed-settings `sshHostAllowlist` on the device allows hosts |
| `[]` | Off; when an administrator delivers it, it also overrides that Claude Code allowlist |
| `["*"]` | Any host |
| `["build01.corp.example.com", "*.dev.example.com"]` | Only hosts that match an entry |

Any value other than an array of strings is treated as `[]`.